A florist's card-message helper is getting a smoke test. The developer wants the deployment pipeline to confirm that trading an Okta token for Claude API access works, and needs to know what a good response and a bad response look like.

In Workload Identity Federation (WIF), the exchange response is the thing to inspect. Success brings back two values: an `access_token` that begins with `sk-ant-oat01-`, and `expires_in`, measured in seconds. The smoke test can assert on the prefix and on the presence of that number.

A failed exchange can come back as an opaque `401` `authentication_error` whose message is `Authentication failed`. When the test sees that, the deny reason is on the Claude Console's authentication history page, `https://platform.claude.com/keys/workload-identity?tab=history`. On the Okta side, the most common cause is an `issuer_url` mismatch, so check for the `/oauth2/<auth-server-id>` path early.